`archiving:read:archived_files` is the granular OAuth scope for getting a Zoom meeting's archived files, and `archiving:read:archived_files:admin` is its admin variant, according to the granular scopes reference in the partner-built Zoom plugin of Anthropic's knowledge-work-plugins repository. `archiving:update:archived_file_auto_delete_status`, with or without `:admin`, covers updating an archived file's auto-delete status. The endpoint that lists archived files differs: it has no unsuffixed scope, only `archiving:read:list_archived_files:admin` and `archiving:read:list_archived_files:master`.